**Q: Am I right that pulling bank transactions from the Xero connector isn't enough to count as the month's register?**

Yes. `get_bank_account_transactions` is not the monthly register by itself, and the Xero reference in the month-end-prep skill (part of Anthropic's Small Business plugin) notes that the tool's own description says not to treat it that way. The bank queue that it returns shows which bank-feed lines have been matched and which have not. The coded detail is carried by bills and invoices. The skill therefore pulls supplier bills with `get_bills` and customer invoices with `get_invoices` alongside the bank lines, and it treats the three together as the register for the close.